A reimbursement analyst and a quality engineer share an office at a company launching an infused therapy in the United States. She needs billing codes, pricing and coverage decisions. He needs the cross-border standards that the product's development should follow. They wonder whether one research tool could serve them both.

The datasets behind Rhizome AI, a plugin that can be added to Claude from the Claude Marketplace, include both categories. Under US market access, its listing names CMS coverage decisions, HCPCS codes and Part B drug pricing, which matches the analyst's list. Under international standards, it names ICH, IMDRF, PIC/S, ISO and GHWP, which is the engineer's territory. Both groups belong to the main datasets in Rhizome AI's listing rather than to the 50+ extra databases set aside for Enterprise accounts.